A Claude usage bundle balance is one shared pool of prepaid usage credits. It applies across Claude, Claude Desktop, Claude Mobile on iOS and Android, Claude Code, Claude Cowork, and third-party products that use your Claude account. The balance is not split by product, so the same bundle covers use beyond your plan's included limits in any of them. Bundles are sold on Pro, Max, Ultra, and Team plans.